A corporate development analyst scripting a valuation workbook keeps adding headings halfway through and then has to chase the rows his formulas point at. He wants a build order that avoids the rework.

The dcf-model skill in Anthropic's financial-services repository prescribes one for discounted cash flow models. All section row positions are defined before any formula is written. All headers and labels go in first, and section dividers and blank rows go in second. Only then are the formulas written, using the row positions that are now locked. Each formula is tested immediately after it is created. Following this sequence, the analyst would fix where the market data, scenario blocks, cash flow projection and sensitivity tables sit before writing a reference such as `=D19*(1+$B$8)`.